Asking Claude Code to check code for quality problems and possible bugs takes only a very small slash command. One frontmatter line, `description: Review code for issues`, supplies the brief text shown in `/help`, and one sentence below it serves as the prompt.

```markdown
---
description: Review code for issues
---

Review this code for quality and potential bugs.
```

Anthropic's plugin-dev toolkit (anthropics/claude-plugins-official) presents this file in its command-development skill README under the name Simple Review Command.